**One header, three clients: what do I send for session-scoped file lists?**

*Our team queries Claude Managed Agents outputs from the SDK, from raw HTTP and from the `ant` CLI. I heard `client.beta.files` takes care of headers.*

It doesn't add this one. Filtering a Files API list by `scope_id`, the filter that narrows results to one session, requires the `managed-agents-2026-04-01` beta header, and you supply it explicitly in each client.

In the TypeScript SDK:

```ts
client.beta.files.list({
  scope_id: session.id,
  betas: ["managed-agents-2026-04-01"],
})
```

On raw HTTP, alongside `?scope_id=<session_id>`:

```
anthropic-beta: managed-agents-2026-04-01
```

In the `ant` CLI:

```
ant beta:files list --scope-id <session_id> --beta managed-agents-2026-04-01
```